A dashboard at a dental-supplies distributor lists how Claude is configured in each Slack channel. Sales managers now ask for an "edit instructions" button, and the developer wonders whether the credential behind the dashboard is enough.

That depends on its scopes. The Claude Tag API, a beta for Claude Enterprise organizations that configures and audits Claude as a Slack teammate, authenticates with an Enterprise Admin API key. The developer asks the organization's primary owner to create it. The `read:claude_tag` scope is required, and a key that makes changes needs `write:claude_tag` in addition. A view-only dashboard gets by on the first scope; the edit button calls for both.

Anthropic's samples read the key from the `ANTHROPIC_API_KEY` environment variable. The key belongs to the organization and keeps working after its creator leaves, so it should stay out of source control.